Take the baseline run of an eval for a Claude-powered app, at the number of repetitions it was actually given. On the metric you intend to move, compute the confidence interval for the paired difference at that many cases and reps (n × R), then halve the interval's width. The result indicates how small a change the eval can resolve, and `/claude-api hillclimb` calls it the noise floor. The workflow puts it in front of the user before round 1 of the change-and-re-run loop.